# How to draw a sweep plot in matplotlib

These steps follow the eval-audit-and-sweep skill from Anthropic's "Picking the Right Model" workshop (anthropics/cwc-workshops), which plots pass rate for each model, thinking and effort combination. Its skeleton should be adapted rather than copied verbatim:

```python
LINESTYLE = {"off": "-", "on": "--"}
EFFORT_SIZE = {"low": 7, "medium": 11, "high": 16}
for model in COLORS:
    for thinking in ("off", "on"):
        pts = sorted(cells_for(model, thinking), key=lambda r: EFFORT_ORDER[r.effort])
        xs, ys = [p.x for p in pts], [p.pass_rate for p in pts]
        ax.plot(xs, ys, LINESTYLE[thinking], color=COLORS[model],
                label=f"{model}, thinking {thinking}")
        for p, x, y in zip(pts, xs, ys):
            ax.plot([x], [y], "o", color=COLORS[model],
                    markersize=EFFORT_SIZE[p.effort],
                    markeredgecolor="white", markeredgewidth=1.2)
leg1 = ax.legend(loc="lower right", title="dashed = thinking on")
ax.add_artist(leg1)
ax.legend(handles=[plt.Line2D([], [], marker="o", color="grey", ls="",
                              markersize=EFFORT_SIZE[e], label=f"effort = {e}")
                   for e in EFFORT_SIZE], loc="center left")
```

1. **Map each dimension to a channel.** `COLORS` gives every model family its colour, `LINESTYLE` makes thinking-off lines solid and thinking-on lines dashed, and `EFFORT_SIZE` enlarges the marker from low to high effort. Leave text labels off the points, because overlapping cells make them collide.
2. **Sort by effort before connecting.** The `sorted` call uses `EFFORT_ORDER`, not the x-value. The skill warns that x-value order makes the line zigzag whenever cost or tokens aren't monotone in effort.
3. **Build two legends.** The series legend has one entry per model and thinking pair and is titled "dashed = thinking on", the only non-obvious encoding. Keep it with `ax.add_artist(leg1)`, then create the small grey effort legend from `plt.Line2D` handles.
4. **Inspect the output.** Read the PNGs back as a first-time viewer would. Look for anything on the canvas that no legend explains, and for legend text that repeats what the entries already make obvious. Correct either problem before the user sees the plots.